**Q: When Claude builds a math check with the k12-check-for-understanding skill, what files do I actually get back?**

You get two files, both HTML. The output reference for the skill, `references/output.md` in Anthropic's GitHub repository anthropics/k12-teacher-skills, tells Claude to produce every check as two separate self-contained `.html` documents. A single combined file is ruled out, and so is markdown.

The names follow a fixed pattern: `cfu_[topic-slug]_student.html` for the handout and `cfu_[topic-slug]_teacher.html` for the guide. The topic slug is a few lowercase words joined by hyphens. With the slug `equivalent-fractions`, the pair would be:

```
cfu_equivalent-fractions_student.html
cfu_equivalent-fractions_teacher.html
```